**Q: I run Claude Code in Ghostty with fullscreen rendering on. Can I get rid of the little image previews?**

Yes. Those previews are image thumbnails, and the environment variable `CLAUDE_CODE_IMAGE_THUMBNAILS` controls them. A value of `0` hides the thumbnails in fullscreen rendering, and a value of `1` shows them. The variable covers two terminals, Ghostty and Kitty, and it needs Claude Code v2.1.346 or later.

Export it in your shell before launching:

```bash
export CLAUDE_CODE_IMAGE_THUMBNAILS=0
claude
```

An export like this lasts only for that terminal session. To have it apply every time `claude` runs, put the variable under the `env` key in `~/.claude/settings.json`.